**Letting several agents collaborate in Claude Code**

For work that calls for several agents collaborating, Claude Code gained a dedicated option on February 5, 2026. Two conditions came with it in version 2.1.32: it was token-intensive, and it had to be turned on by setting `CLAUDE_CODE_EXPERIMENTAL_AGENT_TEAMS=1`. It shipped at that point with research preview status, under the name agent teams.